**We connect a big MCP server with the Claude API's MCP connector, and its tools eat our context. A teammate says we must write out each tool definition by hand so that we can flag it as deferred for the tool search tool. True?**

Your teammate is describing how ordinary tools work, where `defer_loading: true` goes on each definition so that the tool loads only when Claude finds it through search. Tools that arrive through the MCP connector are configured differently: `defer_loading` isn't set on individual tool definitions at all.

The setting lives in the `mcp_toolset` entry, in one of two places. Put it in `default_config` to set it once for the whole server, or put it in `configs` to set it tool by tool.